Palo Alto Networks achieved a 20-30% increase in feature development velocity with Claude on Google Cloud, according to its Claude Platform customer case study. The figure is one of the case study's headline results for the cybersecurity company. The models named in the case study are Claude 3.5 Haiku, used for real-time code completion, and Claude 3.5 Sonnet, used for code chat in the IDE.